An organization aiming for broad daily use of Claude can give all of its groups Claude chat and Claude Cowork, grant Claude Code to the groups that write code every day, and introduce any other surfaces, or places to use Claude, one group at a time when the work requires them. Claude Academy illustrates this Claude Enterprise rollout with its example organization, Pluto, where Engineering and Platform are the code-writing groups that receive Claude Code.